Supports for a below-level reader or writer still have to be designed when a teacher has no assessment results to share. With no oral reading fluency (ORF) scores, running records, phonics screener results or exit ticket data on hand, the grade band decides which student profile is treated as most likely, using three groupings: K–2, 3–5, and 6–8 together with 9–12. Claude receives this fallback from rule R8 in the ELA reference of the `k12-lesson-differentiation` skill in Anthropic's anthropics/k12-teacher-skills repository.